A team building a trip-planning assistant on the Claude API shipped a change that rewrites the system prompt each turn to insert today's weather. Older chats now fail with a 400 `invalid_request_error` saying a thinking block is "bound to a different conversation."

A thinking block is the piece of Claude's response that carries its reasoning, and the app sends it back with later turns. This error means one of the returned blocks failed the API's prefix check, which concerns the content that came before the block.

To diagnose it, put two requests side by side: the one that produced the block and the one that failed. Compare three things: `system`, `tools`, and the messages that precede the block. For the trip planner, the edited `system` value is the first difference to examine.